After leaving a job, a data analyst wants his former employer's card gone from his Claude Ultra subscription. He has entered his own card, yet he can't find a delete button for the old one.

No such button exists. Claude Pro, Max, and Ultra subscriptions purchased on the web have no separate option to remove a card. Updating to a new card in Settings > Billing replaces the old one for billing purposes, and the billing page shows only the current default card. The company card will therefore not be charged again.

Replacing a card does not necessarily erase it, though. Previously used cards may remain stored with Anthropic's payment processor even though they are no longer charged. If the analyst needs the old card fully removed from his account, he has to contact the Claude support team.